**Restricting traffic to the Claude apps gateway**

An operator of the Claude apps gateway may want to allow or deny IP addresses, cap the size of requests, set the time-to-first-byte for an upstream (the provider where inference goes), or limit sign-ins per IP address. The gateway's `gateway.yaml` handles these four needs through optional configuration that falls back to defaults when absent. The names to look for are `access_control`, `limits`, `timeouts` and `rate_limits`.